The input verification for Task 3 (Valuation Analysis) of the initiating-coverage skill, in Anthropic's anthropics/financial-services repository, is a checklist run before any valuation begins. It confirms that the Task 2 financial model exists, that its file path or location is known, and that its projected financials can be accessed. The model must supply five years of projected free cash flow (FCF), revenue projections, EBITDA projections, terminal year metrics, and balance sheet data covering debt, cash and shares. If verification fails, work stops and Task 2 (Financial Modeling) is completed first.